After prospects have been uploaded to FINNY, a user may want to know how far along those uploads are. Progress on recent uploads can be followed from inside Claude, in the same place where prospect lists are previewed and approved for upload. Both abilities belong to the FINNY connector for Claude, whose tools include `get_upload_status` and `upload_prospects`.